While testing a tool that drafts knitting-pattern instructions from a designer's sketches and notes, a developer collects several questions about the Claude model producing the drafts. The shop pays through Google Cloud, and nobody is sure whether Google staff are the ones to answer questions about an Anthropic model.

The tool calls Claude Models on Google Cloud (Anthropic managed), in which Anthropic runs the Claude API and the customer connects through a Google Cloud project. Questions about the models go to Anthropic Support, whose scope is Claude itself: models, API errors, and rate limits. The way to reach it is described at https://support.claude.com/en/articles/9015913-how-to-get-support. Paying through Google Cloud doesn't change this routing. Google Cloud Support is responsible for a different set of topics, namely the Google Cloud account, access, and billing.